**Confirming the redirect URI for Workforce Identity sign-in**

To verify that the redirect URI for the terminal was registered correctly, an admin who uses in-app Workforce Identity sign-in in the Enterprise Admin Console waits until sign-in from Claude Code is turned on, then asks a single developer for a test. That developer needs Claude Code 2.1.345 or later, enters `/login`, and completes the sign-in at the organization's identity provider. The result is visible by running `/status`, where `signed in` appears in the **Google Cloud sign-in** row.